A setup script written by Priyanka, a developer at a museum, stopped halfway through connecting Claude's configuration to a list of Slack channels. She doesn't know which channels were finished and wonders what happens if she simply runs the script again from the top.

The script calls Attach Bundle in Anthropic's beta Claude Tag API, which attaches a Bundle (a holder of instructions, Plugins, repositories, credentials and domains) to a Slack channel or Slack workspace:

```http
POST /v1/organizations/claude_tag/bundles/{bundle_id}/targets
```

Each attachment is represented by a Bundle Target. When the Bundle is already attached to the channel or workspace in the request, Attach Bundle returns the existing Bundle Target. For the channels that the first run completed, Priyanka therefore gets back the Bundle Targets made then, and the remaining channels are attached, provided that they are already set up.